**I ran `/clear` in Claude Code and now I need that conversation back. Is it gone for good? Also curious how to branch off a conversation without losing its history.**

It's still there. `/clear` begins a new session, but the earlier one remains stored, and `/resume` brings it back. Claude Code gives you a few other ways to handle sessions, which are conversations tied to your current directory. You can resume one from the command line:

```
claude -c
```

For branching, use the `--fork-session` flag, which forks the session so the history is preserved under a new session ID. You can also run several sessions in parallel across terminals.